**Can the thinking budget equal `max_tokens`?**

*I set both `max_tokens` and `budget_tokens` to 8000 for extended thinking, figuring equal values were fine. The Claude API answered with a 400 that begins:*

```text
`max_tokens` must be greater than `thinking.budget_tokens`.
```

Equal values aren't allowed here. This `invalid_request_error` appears when the extended thinking budget is the same as `max_tokens` or larger, and interleaving (thinking after tool results, requested with the `interleaved-thinking-2025-05-14` beta on models where it works) isn't in effect.

You can fix it from either side. Increase `max_tokens` so that it's above 8000, or reduce `budget_tokens` so that it's below `max_tokens`. If you reduce the budget, keep it at 1,024 or more, which is the minimum.